`zoom` is a member tool of the Claude API's computer toolset (`computer_toolset_20260801`) that is answered with an image, yet it leaves the coordinate system alone. After a `zoom`, the coordinates in Claude's calls still refer to the pixel space of the full screenshots that the application returns. Sizing those screenshots is the application's job, because they must already fit the model's image limits at the time they are sent.